**Enforcement probe for preserved thinking: conditions for a valid result**

The enforcement probe tells a developer whether the Claude API returns an error when a replayed `thinking` block no longer matches its conversation. It is valid under these conditions:

- The history was produced by the target model itself.
- The edit sits before at least one `thinking` block.
- The request carries the `thinking-binding-controls-2026-08-01` beta header and omits `prefix_mismatch_behavior`.

A 400 is the check's error only when the same request with the unedited history avoids it. An empty array in the response is evidence of nothing.